**Declaring which Claude Code versions a marketplace plugin supports**

A plugin that works only on certain Claude Code versions can say so in its `marketplace.json` entry with a semver range, for example `>=2.1.400`. The range goes under the `claude-code` key of the `engines` object, a field that needs Claude Code v2.1.323 or later:

```json
"name": "my-plugin",
"engines": { "claude-code": ">=2.1.400" }
```

There is a cost for older clients. A single entry with this field makes Claude Code v2.0.15 through v2.1.75 reject the entire file, not just that plugin. Marketplaces that must work on those versions should leave it out of all entries.